The tag *applied and measured* has a precondition in `/claude-api cost-optimize`, the Claude API cost workflow: the user must have approved the measurement runs for that lever (cost-cutting change). A diff with this tag reports two things. It sets the expected cost per task beside the measured cost per task, and it says whether the pass rate held. Without approval for the runs, the lever stays a proposal.